To find out why a scheduled deployment (an agent run on a cron schedule) produced no session, read the failed run record that Claude Managed Agents, in beta, wrote for that attempt. An archived environment appears as `environment_archived_error` and an archived agent as `agent_archived_error`. Vault problems show up as `vault_not_found_error` or `vault_archived_error`, and rate limiting as `session_rate_limited_error`; `unknown_error` is another possible value. The value sits in the record's `error.type`, as in this excerpt:

```json
{
  "session_id": null,
  "error": { "type": "environment_archived_error", "message": "environment `env_01abc` is archived" }
}
```